`org_compliance_api_settings_updated` is the activity written to the Compliance API's Activity Feed when the Compliance API is turned off, or back on, in Claude Console. It shows who changed the setting and when. Other activity is not recorded while the Compliance API is off, but this one is an exception, so the disable itself appears in the feed. Access Transparency events are a second exception and are also recorded during that time.